**A breakpoint that follows the end of the conversation**

On turn two of a chat the cached prefix ends near turn two, and on turn thirty it ends near turn thirty, although the code never moved a marker. If the very last block cannot serve as a cache target, the nearest earlier block that can is used without any notice, and when none exists this mechanism caches nothing. The Claude API feature behaving this way is automatic caching, enabled by `cache_control` at the request's top level.

```json
"cache_control": {"type": "ephemeral"}
```